To pick up where the last session stopped, a long-running Claude Code agent needs a handoff note, and reading it should be the first action of every session. The example CLAUDE.md in Anthropic's GitHub repository anthropics/cwc-long-running-agents gives exactly this instruction under the heading "Always start here". When no note is present, Claude is told to create one containing four empty sections, `## Done`, `## In progress`, `## Next` and `## Notes`. The file that holds the note is named `PROGRESS.md`.